`CLAUDE_CODE_OTEL_FLUSH_TIMEOUT_MS` and `CLAUDE_CODE_OTEL_SHUTDOWN_TIMEOUT_MS` are two Claude Code environment variables that set OpenTelemetry timeouts, both in milliseconds. The first is the timeout for flushing pending OpenTelemetry spans and defaults to 5000. The second is the timeout for the OpenTelemetry exporter to finish on shutdown and defaults to 2000. This example doubles each one:

```bash
export CLAUDE_CODE_OTEL_FLUSH_TIMEOUT_MS="10000"
export CLAUDE_CODE_OTEL_SHUTDOWN_TIMEOUT_MS="4000"
claude
```